Not every model on the Claude API accepts a `{"role": "system", ...}` message appended to `messages[]` in the middle of a conversation. An agent running on one of those models may still need updated instructions, and editing the system prompt mid-session invalidates the prompt cache. The way around both constraints is to deliver the new instruction in the user turn, inside a `<system-reminder>` text block.